**`claude auth login --console`**

The `--console` flag belongs to the `claude auth login` command in Claude Code. Version 2.1.79, released on March 18, 2026, added it for Anthropic Console authentication, the sign-in route associated with API billing. The flag follows the login command when it is run from a shell:

```bash
claude auth login --console
```